**The MCP `Task` object**

`Task` carries operational metadata about ongoing work in the Model Context Protocol Tasks extension, as defined in SEP-2663 (created 2026-04-27; a historical record, with the current specification authoritative). `taskId` is a stable identifier, and `createdAt` and `lastUpdatedAt` are ISO 8601 timestamps. Those three, plus `status` and `ttlMs`, are required. `statusMessage` and `pollIntervalMs` are optional. In TypeScript:

```typescript
interface Task {
  taskId: string;
  status: "working" | "input_required" | "completed" | "cancelled" | "failed";
  statusMessage?: string;
  createdAt: string;
  lastUpdatedAt: string;
  ttlMs: number | null;
  pollIntervalMs?: number;
}
```